The entity-compliance skill in Anthropic's corporate-legal plugin (repository anthropics/claude-for-legal) lists seven trigger phrases in its description. It is meant to be used when a user says "entity compliance", "filing deadlines", "annual reports due", "entity tracker", "what filings are due", "entity health", or "good standing". The skill itself is a tracker that calculates filing deadlines by entity and jurisdiction.